`results.jsonl` holds one line per case per rep in the `/claude-api hillclimb` eval workflow for Claude apps, and a row can list the files that a case took as input through an `attachments` array:

```json
"attachments": [{"kind":"pdf","ref":"baseline/inputs/case_3.pdf","alt":"source doc"}]
```

Here `kind` is the artifact type, `ref` is the file's path relative to the flow root, and `alt` is an optional description. The full report viewer draws these input artifacts above the first user turn of the transcript. The lite report does not render them.